The Claude account that runs the Console for a home-brewing recipe app has been registered in the app since its first day, so it can't play a newcomer. The developer keeps a second, personal Claude account and wonders how to try registration with it.

Testing sign-up from your connector, part of the Signing in with Claude beta, works with an account other than the Console one. In the Claude Console, she opens the OAuth app's **Settings** tab and finds the connector under **Connectors**. The row gives two routes to the test page on claude.ai, where the **Continue with Claude** dialog box appears. **Test sign-in** opens it as the account used in the Console. **Copy test link**, in the row's menu, provides a link to open as another account. Her personal account fits the second route, provided its email address has no account in the app.